A front-end developer designing a support widget reserved room for exactly one source link per passage. In testing, some passages clearly drew on two separate sentences from a help article, and his widget showed only the first.

In the Claude API citations feature, a text block's `citations` value is a list, and a single block can carry several citations. The Claude Cookbook's Citations notebook, which uses the Python SDK and `claude-sonnet-5-5`, shows this with a chatbot for a made-up company, PetWorld. One answer passage about tracking numbers is marked `[1] [2]`, pointing to two sentences from the same article:

```text
[1] "Once your order ships, you'll receive an email with a tracking number." found in "Order Tracking Information"
[2] "If you haven't received a tracking number within 48 hours of your order confirmation, please contact our customer support team." found in "Order Tracking Information"
```

The widget should loop over all of `content.citations` for each text block and show a marker for each one.